**Q: Columns in the consent tracker from the corporate-legal plugin's material-contract-schedule skill?**

There are six: Schedule #, Counterparty, Consent required, Status, Owner and Due. The `material-contract-schedule` skill in anthropics/claude-for-legal calls this table the consent tracking overlay. It is an internal record of which contracts on the material contracts disclosure schedule need consent. The template looks like this:

```markdown
| Schedule # | Counterparty | Consent required | Status | Owner | Due |
|---|---|---|---|---|---|
| 3.X(a)(1) | [name] | Yes — CoC §12.2 | Requested | [name] | [date] |
```

In the sample row, "CoC" refers to a change-of-control provision, and the status is "Requested". The overlay feeds closing-checklist.